**Q: Meeting SDK auth keeps failing. What do I check?**

It depends on which symptom you see. The troubleshooting guide in the partner-built Zoom plugin for Claude separates three Zoom Meeting SDK authentication issues. When authentication simply fails, the possible cause is invalid credentials, so check your SDK Key/Secret. When the token has expired, the JWT is probably too old, and the fix is to generate a fresh signature. When the signature is reported as invalid, the wrong secret may have been used, so verify the SDK Secret. Two of the three therefore come down to your credentials, while the expired token is a matter of age.